The `data-consolidate` skill in Anthropic's Claude for Manufacturing plugin sorts every join failure into one of eight mismatch classes. A join failure is a row that finds no partner when two datasets are joined on a key. The skill reports each class separately and gives both counts and example rows for it. Its reference file, `mismatch-classes.md`, explains the reasoning: an unmatched row is not a nuisance to be counted, and is "usually a real business problem in disguise."